A freelance web developer selected several findings for fixing in the Claude Security plugin for Claude Code, and one came back without a patch. She has to handle it herself, so she needs the reason and some idea of where to begin.

Two fields in `patches.json`, the fix job's working record, cover this. Units with status `declined` or `skipped_stale` carry a `decline_reason`, which explains in a sentence the user can read why no patch was written. A `declined` unit may also carry `recommendation`, an optional field holding the report's original fix recommendation so the user still has it.

```json
"decline_reason": "I couldn't establish that the fix leaves existing download behaviour unchanged, and the fresh reviewer found the finding's exploit still reachable through the thumbnail handler, so no patch was written.",
"recommendation": "Resolve the requested path against the attachments root and reject anything outside it before opening the file."
```

Both appear in the declined unit's `F<n>.md` note.